Copying tokens by hand and generating certificates on a laptop has worn out the platform engineer at an online bookstore. She is connecting a Claude agent to the catalog MCP server on a private Kubernetes cluster, and would prefer that the deployment obtain its own credentials.

For MCP tunnels on Claude Platform (research preview, access by request), programmatic access does this, and it is the recommended way for the tunnel stack in your network to authenticate to the Tunnels API. You set up Workload Identity Federation during tunnel creation. The stack then mints short-lived API tokens from your identity provider, fetches the tunnel token, and generates and registers a CA certificate automatically.

She needs permission to manage federation rules, a registered OIDC issuer, and a federation rule with the `workspace:manage_tunnels` scope. In the Claude Console's **Create tunnel** dialog, she turns on **Set up programmatic access**.